**What does Legora's leadership think about AI versus human lawyers?**

Max Junestrand, CEO of the legal technology company Legora, favors the combination. In Anthropic's customer story he said: "At Legora, we have a strong belief that humans alongside AI will outperform even the very best AI tools alone, and outperform humans without AI." He also expects large changes in the profession, saying, "AI is becoming fundamental to how legal work gets done and will reshape how law firms and in-house teams operate." The story summarizes Legora's outlook as AI transforming legal practice with humans at the center. Legora uses Claude throughout its platform.